**Inside the session or around it: which kind of hook**

Where a script executes tells you which kind of hook it is in a Claude Code self-hosted environment (public beta, Team and Enterprise plans). Something that fires within the running session is a Claude Code hook. Something that executes on the runner, surrounding the session, to take over a stage of the per-session pipeline such as cloning the repository, is a separate mechanism loaded from the `--hooks-dir` directory. That second kind is the lifecycle hook.